Tomasz is building a note-drafting tool server and assumed that whatever it remembers would last exactly one chat. He searches for the rule that promises this and finds none.

His server speaks the Model Context Protocol (MCP), and the memory he relied on was the session, a protocol-level container for state across calls. SEP-2567, a Final proposal created 2026-03-11, records that the spec of that time never said when a session begins or ends, because the host application decided. Deployed clients varied widely, and few matched a session to a conversation.

The proposal removes sessions and points to explicit state handles: a creation tool returns an ID, and the model passes it to later calls, as `create_basket()` returns a `basket_id` for `add_item(basket_id, ...)`. Tomasz can give each draft an ID the same way. The current MCP specification holds the authoritative requirements.